A kite-surfing school's booking assistant checks conditions before suggesting a lesson, and the lookup is meaningless without a place. Its Go developer wants two things written into the tool's definition: that the city must be supplied, and what the field means. So far both exist only as a code comment.

With the Anthropic Go SDK's beta tool runner, which manages Claude's tool use loop, the tool's input schema is generated from the tags on a Go struct. A `jsonschema` tag placed beside the `json` tag carries both details:

```go
type GetWeatherInput struct {
    City string `json:"city" jsonschema:"required,description=The city name"`
}
```

Here `required` marks the field as mandatory, and `description=The city name` describes it. When this struct is the input type of the handler passed to `toolrunner.NewBetaToolFromJSONSchema`, both end up in the generated schema.